**Retention for new conversations in Unified Claude**

New conversations that are tasks fall under the task retention period in Claude Desktop on 3P (third-party deployments). This matters once Unified Claude, the single view for chats and tasks, is turned on by setting `desktopHome` to `standard`. To cover those conversations, configure the task retention period in addition to the chat setting. The advice applies to any administrator who already relies on `chatSessionRetentionDays`.